An esports tournament platform debugs its bracket-scheduling agent from the terminal, but its backend is written in Go. A developer found the right query for a run's latest idle event on the command line, and the flag names did not carry over to her service.

The parameters for listing session events in Claude Managed Agents (beta) are spelled differently by client:

| Parameter | CLI | C# and Go |
| --- | --- | --- |
| `types` | `--type` | `Types` |
| `order` | `--order` | `Order` |
| `limit` | `--max-items` | `Limit` |

In curl, `types` is written `types[]`. Her CLI flags `--type`, `--order` and `--max-items` therefore become `Types`, `Order` and `Limit` in Go. The values stay the same: `session.status_idle`, `desc` and `1`.